To make sure no edit reaches the original CAD model, the copy is made first and parameters are changed only afterwards. A read-only check of the active document's name must show the new document before anything is written; finding the prior model still active ends the run at that point. This save-as-then-confirm order is the second step of the procedure that Claude follows in `adapt-prior-model.md`, a reference file of the Claude for Manufacturing plugin.